**Review comments on a draft eval runner for a Claude app on Amazon Bedrock**

The runner under review feeds multi-turn test conversations to a Claude-powered assistant and scores them with judge calls, which are model requests that grade the outputs. These comments should be resolved before the first full paid pass.

**1. Provider mismatch.** The app calls Claude through Amazon Bedrock, but the judge uses the first-party Anthropic API client. All runner code, the judge included, must use the client class and model-ID format of the app's own provider. The same holds for apps on Claude Platform on AWS, Vertex AI or Foundry.

**2. Missing per-case fields.** Only the output text is saved. Record `model`, `usage` and `stop_reason` too, or the report has no way to work out cost or mark truncated outputs. The app's streaming wrapper does not expose them at present, so extend its final event with a small additive change.

**3. Unnecessary stubs.** Every tool is replaced with a stand-in, although these tools run safely and reproducibly. Go through the real entry point and measure real outcomes where that is possible.

**4. Grading unit.** Each assistant turn is scored independently, and nobody asked for that. A turn that builds on an earlier mistake can look correct alone and pass while the conversation is wrong. The other options are the final response only or the whole trajectory. Default to the conversation outcome.

**5. Health check.** After these fixes, check the eval against the five-part health checklist: task design, harness design, metrics hygiene, grader design, and ability to detect the change being tested.